`ultracode` is the trigger keyword for dynamic workflows in Claude Code as of version 2.1.160, which renamed it from `workflow`. The keyword is highlighted in violet in the prompt input. After the rename, the word "workflow" no longer triggers a run, although a user who asks for one in their own words still gets it.